**I've got a customer call this afternoon. The CRM has some of the story and our Slack chatter has the rest. Can Claude put the two together for me?**

Ask Claude Tag for a pre-call brief, which pairs what is in the system with what was discussed in the Slack channel. Post something like this in the account or deal channel:

```text
@Claude brief me on Initech before my 2pm: account history, recent activity, and anything discussed in this channel lately.
```

Replace the account name and meeting time with your own. Claude posts progress in that thread and delivers the brief there as well. The channel needs a Go-to-market connection, such as Salesforce, HubSpot or Gong, so that Claude can pull the account records.